Henrik's team reaches models on Microsoft Foundry through a company gateway that adds its own sign-in header to requests. His developers have no Azure credentials on their machines, and he wants Claude Code to work without them.

`CLAUDE_CODE_SKIP_FOUNDRY_AUTH` skips Azure authentication for Microsoft Foundry, for a proxy or gateway that injects its own `Authorization` header. With it set, Claude Code sends requests without an Azure credential. It also preserves an `Authorization` header that Henrik supplies, for example through `ANTHROPIC_CUSTOM_HEADERS`. He can set the variable in the shell before launching `claude` or under the `env` key of a `settings.json` file.

There is one exception to check on each machine. Claude Code ignores the variable when `ANTHROPIC_FOUNDRY_API_KEY` or `ANTHROPIC_FOUNDRY_AUTH_TOKEN` is set, so Henrik makes sure neither is left in a shell profile or settings file.